A developer's machine has a shared AWS profile and also has `AWS_ACCESS_KEY_ID`, `AWS_SECRET_ACCESS_KEY` and `AWS_SESSION_TOKEN` exported in the shell. A Claude Platform on AWS client started there uses the environment variables, since they rank above the shared profile. Credentials passed explicitly to the constructor would outrank both. An assumed role or instance metadata sits in last place, after the shared profile. This ordering is the standard AWS precedence chain, which the client uses to resolve the credentials for its SigV4-signed requests.